Tomás runs a two-person shop that is moving a logistics tool to another language. His first plan is to write "please don't build or run tests" in every agent's instructions. He also notices that his project's commands differ from the ones in the starter file he was given.

The Claude Code Migration Kit handles its in-loop bans differently: commands are "banned by configuration, not by asking nicely." The bans are deny rules in `.claude/settings.json`, copied from the kit's `templates/settings.json`.

The deny list is a template, so Tomás substitutes his target's own build and test commands. The rules also aren't meant to stay fixed for the whole migration. In phases where the human or the build daemon (the process that re-runs tests) needs the commands back, he removes or adjusts the relevant rules.